**Monitor tool (Claude Code)**

Monitor is a tool that arrived in version 2.1.98 of Claude Code, the agentic coding tool from Anthropic that runs in the terminal. Its job is to stream events from background scripts. The changelog in the anthropics/claude-code repository records it with the line "Added Monitor tool for streaming events from background scripts".